**Planning note: onboarding engineers who will build agents on the Claude API**

*Resource.* The course "Building with the Claude API" is on Claude Academy at academy.claude.com.

*Scope of the course.* It begins with Accessing Claude with the API, followed by two prompt modules, Prompt evaluation and Prompt engineering techniques. The middle holds Tool use with Claude, RAG (Retrieval Augmented Generation) and Agentic Search, Features of Claude, and Model Context Protocol. Anthropic apps (Claude Code and computer use) and Agents and workflows come late, and a Final assessment closes the course.

*Priority one: "Tool use with Claude".* Engineers get lessons on tool functions, tool schemas, handling message blocks and sending tool results. The module extends these to multi-turn conversations with tools and to using multiple tools. Fine-grained tool calling has its own lesson, as do the text edit tool and the web search tool.

*Priority two: "Agents and workflows".* This is the last teaching module before the Final assessment. Parallelization workflows, chaining workflows and routing workflows each receive a lesson. "Agents and tools" and "Environment inspection" follow, and "Workflows vs agents" is the closing lesson ahead of the module's quiz.

*Sequencing.* Tool use is the fourth module and agents the ninth, so an engineer following the listed order studies tools well before reaching "Agents and tools". A team still choosing between a workflow design and an agent design can direct people to "Workflows vs agents".